The Nutrient PDF Editor plugin in the Claude marketplace provides 16 tools for working with PDFs from Claude. Four of them deal with opening and closing documents and with the view state:

- `open_document`
- `close_document`
- `get_view_state`
- `set_view_state`

The first pair covers opening and closing a document, and the second pair covers getting and setting the view state.